Anthropic's repository anthropics/launch-your-agent, a Claude Code skill for building agents on Claude Managed Agents, is open to forking. Its CONTRIBUTING.md file tells readers, "Feel free to fork it and adapt it under the terms of the" Apache 2.0 license. The invitation covers forking and adapting, while the repository itself takes no external issues or pull requests.